`tool_use_id` ties each result to the call it answers when an application works with Claude Platform's browser use tool. For every member `tool_use` block (one browser action that Claude requested), the application sends back exactly one `tool_result` in the `user` message of its next request. Each result also repeats `toolset_name` with the value `"browser"`.

```json
{
  "type": "tool_result",
  "tool_use_id": "toolu_01UvHU5cDyTZ2vXKf5wCkPqR",
  "toolset_name": "browser",
  "content": [
    { "type": "text", "text": "link \"Pricing\" [ref_5]" }
  ]
}
```